**Does the Claude Console need anything GKE-flavored when I federate a cluster that uses Workload Identity?**

No GKE-specific setup is needed on the Anthropic side. Once GKE Workload Identity is enabled and your Kubernetes service account is bound to a Google service account through the `iam.gke.io/gcp-service-account` annotation, the GKE metadata server returns a Google-signed token like the one a Cloud Run service or Compute Engine instance receives. Three things match across those platforms: the issuer (`https://accounts.google.com`), the `email` claim, and the URL used to fetch the token.

So you configure Workload Identity Federation for the Claude API the standard Google Cloud way, by registering the Google issuer and creating a federation rule. This applies to the bound setup only. Pods that use the cluster's own OIDC issuer follow the Kubernetes federation pattern instead.